An accountant advising a buyer suspects that a target's reported profits look better than the underlying business and wants a complete list of what to test in the books. The financial workstream of the `dd-checklist` skill, part of the private-equity plugin in Anthropic's anthropics/financial-services repository, lists seven items.

Quality of earnings (QoE) comes first and covers revenue and EBITDA adjustments, EBITDA being earnings before interest, taxes, depreciation and amortization. Working capital analysis compares normalized with actual figures. The list continues with debt and debt-like items, and with capital expenditure split into maintenance and growth. It then covers tax structure and exposure, and audit history together with accounting policies. The seventh item is pro forma adjustments, with run-rate and synergies named as the cases. In the skill's sample status table, the QoE report appears as a P0 item in the Financial workstream.